Olu's price-comparison server pads its prompts with pleas like "always look it up first" and, on the last round, "stop looking things up."

His Model Context Protocol (MCP) server uses sampling, which requests model generations through the client, and sampling has a setting for this: `CreateMessageRequest.params.toolChoice`. With `{mode: "auto"}`, the default, the model decides whether to use tools. With `{mode: "required"}`, the model MUST use at least one tool before completing. With `{mode: "none"}`, it MUST NOT use any. Olu puts this in the first request's `params`:

```json
"toolChoice": { "mode": "required" }
```

On the last iteration he passes `"none"` to force a final result. Tool-enabled requests MUST NOT be sent to clients that have not declared the `sampling.tools` capability.

Sampling is deprecated as of protocol version 2026-07-28: existing implementations SHOULD migrate to direct LLM provider API integration, and new ones SHOULD NOT adopt it.